Before committing to an architecture, the two engineers behind a museum audio-guide startup want to know where they can run spend-capped agents. One prefers AWS, the other Google Cloud. They also wonder whether last month's test conversations disappear on their own.

Session budgets, the hard dollar ceilings of Claude Managed Agents, are in beta on three platforms: the Claude API, Claude Platform on AWS, and Claude Models on Google Cloud (Anthropic managed). Either preference is covered, with beta status in every case. The beta header is `managed-agents-2026-04-01`.

The test conversations do not clear themselves. Managed Agents sessions are stateful resources, and their transcripts persist until you delete them. Managed Agents is not eligible for ZDR (zero data retention), with one exception: self-hosted Managed Agents under Legacy ZDR. If the team wants the old transcripts gone, deleting them is a step they have to take.